**List Plugin Shares** is an endpoint of the Claude Plugins API, called as `GET /v1/organizations/plugins/{plugin_id}/shares`. It returns the shares that the owner of a member-owned Plugin has given, ordered with the most recently granted first. A share can go to every member of the organization, to an RBAC Group, or to one member. The `plugin_id` path parameter is the Plugin's ID, which carries the prefix `plugin_`, as in `plugin_01JyHfbRkZvD1gW7oTqXc3Ne`. The Plugins API serves Claude Enterprise organizations only, and organizations with HIPAA readiness enabled cannot use it.